Getting Claude to imitate a persona well, and to generalize that persona's traits, depends in part on how much the prompt tells it. Describe the personality thoroughly, explain the background, and spell out particular traits or quirks. Supplying this detailed information when setting up the character is Anthropic's tip for developers who define a role for Claude through a system prompt.